Two cleanups come before a refused Claude response's partial content is reused on another model. Any `tool_use` blocks are dropped, and a final text block loses its trailing whitespace. In the Python SDK:

```python
blocks = [block for block in response.content if block.type != "tool_use"]
if blocks and blocks[-1].type == "text":
    blocks[-1] = blocks[-1].model_copy(update={"text": blocks[-1].text.rstrip()})
retry_messages = [*messages, {"role": "assistant", "content": blocks}]
```

Sending `retry_messages` with the refusal's token in `fallback_credit_token` produces the continuation retry of fallback credit, a beta feature enabled by `fallback-credit-2026-07-01`.